Surveyors in the field save point files that a mapping firm's Model Context Protocol (MCP) server publishes as resources. The developer, working in TypeScript, started keeping a list of MIME types to skip, since placing some of these files in a message ended in `UnsupportedMCPValueError`.

That error comes from `mcpResourceToContent()` in the Anthropic TypeScript SDK. It turns a resource into message content and throws when the Claude API doesn't support the value, an unsupported MIME type included. A second helper, `mcpResourceToFile()`, has no such restriction: it accepts any MIME type. Its output goes to `anthropic.files.upload()`.

```typescript
import { mcpResourceToFile } from "@anthropic-ai/sdk/helpers/beta/mcp";

const fileResource = await mcpClient.readResource({ uri: "file:///path/to/data.json" });
await anthropic.files.upload({ file: mcpResourceToFile(fileResource) });
```

Here `mcpClient` is a connected MCP client and `anthropic` is the SDK client. The helper lives in a beta module, as the import path shows.